If Claude's commits in a Claude Tag Slack channel aren't getting a vulnerability review, the likely reason is that the reviewing plugin hasn't been added, because it doesn't come switched on. An admin can add it from the **Skills and plugins** tab, or open a bundle's page, click **Add** under **What's in it**, and choose **Plugin**. Only threads started after that point, in channels the plugin covers, get the review; older threads keep their original set. The plugin to look for is Anthropic's **Security Guidance**.